To change whether Slack channels get Claude by default across the whole organization, ask an organization owner. The owner opens https://claude.ai/admin-settings/claude-tag/channels/slack, the **Slack** page of Claude Tag settings in claude.ai. Before disabling the default, the owner checks Claude Tag read-only mode and turns it off if it's active, and Claude should already be on in every approved channel so that active teams keep it. The control the owner is looking for is labeled **Enable Claude Tag in Slack**.